A background agent in Claude Code may be in the middle of a command when a message is sent to it. From release 2.1.317, that running command shifts to the background without being stopped, so the agent receives the message sooner than it did before. The change was made to SendMessage.